The AI-Assisted Agent Generation Template, part of the plugin-dev plugin for Claude Code plugin development in anthropics/claude-plugins-official, lays out its usage pattern in four steps. Step 1 is describing the agent need. Step 2 is sending the generation prompt to Claude. In Step 3, Claude returns a JSON configuration for the agent. Step 4 converts that JSON into an agent file, a Markdown file in the `agents/` directory.